**Reference: Slash Commands in the ActiveCampaign Plugin for Claude**

Five slash commands ship with the ActiveCampaign plugin for Claude. They sit alongside six components (`automation-builder`, `campaign-strategist`, `contact-operations`, `deals-crm`, `deliverability-advisor` and `reporting-analyst`) and two others, `data-operations` and `marketing-planner`. Four of the commands examine a single area, and the fifth summarizes across areas.

**`/audience-health`**
The subject is contacts. The command analyzes contact list health, engagement levels and data quality, and it supplies recommendations for cleanup.

**`/automation-audit`**
Active automations are reviewed, and the ones worth attention are surfaced. The audit covers counts of entered and completed, likely drop-off, stale workflows and recommendations.

**`/campaign-report`**
Recent email campaigns are the input. The output is a performance report made up of metrics, trends and recommendations.

**`/deal-pipeline-review`**
This command reviews the structure of the deal pipeline, the set of stages that deals move through. It surfaces deals by stage, the top deals by value and deals that are likely stuck.

**`/weekly-digest`**
The broadest of the five, it generates a weekly marketing digest. The digest summarizes activity in campaigns, automations, contacts and deals.

Two descriptions in the plugin's marketplace listing carry the qualifier "likely": the drop-off reported by `/automation-audit` and the stuck deals reported by `/deal-pipeline-review`. Recommendations are named as part of the output for three commands, `/audience-health`, `/automation-audit` and `/campaign-report`.